You.com reached a milestone in December 2022, when it became the first to connect a large language model (LLM) to live web access, according to Anthropic's customer story on the company. The connection let You.com give users responses that were up to date and verifiable, with citations. It followed the company's earlier step, in 2021, of integrating LLMs into a search context.